`AnthropicBedrockMantle` is the TypeScript client to use with Amazon Bedrock's `bedrock-mantle` endpoint when calling Claude. It ships in `@anthropic-ai/bedrock-sdk` together with a second client, `AnthropicBedrock`, which is meant for the `InvokeModel` API on the `bedrock-runtime` endpoint. A single install provides both, so the endpoint in use decides which one an application picks.

```bash
npm install @anthropic-ai/bedrock-sdk
```